**Sending one plugin ID to a Claude Tag Bundle that holds five**

A request carrying a single ID leaves the Bundle with that single plugin. Every plugin missing from the request is removed, and restoring one isn't always possible. The Claude Tag API, a Claude Enterprise beta, ignores duplicate IDs, treats `null` or an empty list as clearing the plugins, and makes no change when the field is absent. An extra field in the body earns a `400`. These rules describe how `plugin_ids` works in Update Bundle Plugins.